A junior developer at a utility company is sketching his first Zoom Contact Center integration and needs to know what order the pieces go in. The `build-zoom-contact-center-app` skill, in the partner-built Zoom plugin of the anthropics/knowledge-work-plugins repository, describes a common lifecycle pattern in seven steps:

1. Initialize platform context early.
2. Build a channel item.
3. Get the service or client instance.
4. Register listeners or delegates before user interaction.
5. Start the flow.
6. Handle engagement state changes and context switching.
7. End the flow and release resources.

The first four steps are setup, and all of them come before the flow starts. The last two cover what happens during an engagement and the cleanup afterward. The developer can lay out his code in this sequence and fill in each step for his platform.